# Troubleshooting: Where Are My MCP Tunnel's Credentials Stored?

**Situation.** You operate an MCP tunnel on Claude Platform (research preview) and must locate its secrets to protect or delete them. The location depends on the deployment tool and on whether setup was programmatic or manual.

**Helm, programmatic access.** Look for one Kubernetes Secret named after the release, created by the setup component.

**Helm, no programmatic access.** Look for `mcp-tunnel-token` and `mcp-tunnel-cert`, which you created yourself.

**Docker Compose.** Private keys and certificates are in `data/`. The tunnel token is in `data/tunnel-token` after the programmatic flow. If that file is absent because you used the manual flow, the token is in your shell environment. Searching `config/` or `docker-compose.yaml` will turn up no secrets.

**While the tunnel is in service.** Apply your organization's secrets-management practices to private keys and tunnel tokens at rest. Rotate the server certificate and tunnel token on a schedule, and do so immediately on any suspicion of compromise.

**When decommissioning.** Deletion is the final step, after stopping the tunnel's deployed components and archiving it in the Claude Console. On Helm:

```bash
kubectl -n mcp-tunnel delete secret \
  mcp-tunnel mcp-tunnel-token mcp-tunnel-cert \
  --ignore-not-found
```

On Docker Compose:

```bash
sudo rm -rf data
```

The `config/` directory and `docker-compose.yaml` may stay for a later re-provisioning.